The E2e plugin in the Claude plugin marketplace shows three items under "What's included" on its listing. The first shares the plugin's name, E2e, and is marked "Runs on your computer." The second is create-verification-skill, which generates a project-local verify-<app> skill and feature map. The third is e2e, in lowercase, which writes, migrates, runs and debugs end-to-end tests.